**Q: A teammate says encrypting the passwords in my Maven `settings.xml` won't hide them from commands sandboxed by srt on Windows. Is she right?**

She is, once the profile read grant is in place. That grant, part of the Anthropic Sandbox Runtime's Windows alpha, lets sandboxed commands read `%USERPROFILE%\.m2\settings.xml` and also Maven's master password files, `settings-security.xml` and `settings-security4.xml`. Those two are readable by design, so a sandboxed command can decrypt the passwords stored in `settings.xml`.

To keep one of these files unreadable, list it in `credentials.files` or `filesystem.denyRead` for your sessions, or exclude it from the grant for every session.